# Worked example: offboarding a developer who used Claude Desktop over SSH

Dana, an administrator, is offboarding Sam, who ran Claude Code on the Linux machine `dev.example.com` through Claude Desktop's SSH sessions. Their organization manages membership through SCIM.

**Account.** Dana deactivates Sam in the identity provider. Sign-ins normally end within a few minutes of a removal, counted under SCIM from when the provider has sent the change. She then checks **Organization settings > Members** at claude.ai. Sam's email address had been changed in the provider earlier, so she searches for both addresses and finds the old one still listed. She selects **Sign out everywhere** in that row's menu, and an Owner selects **Check for updates** under **Directory sync**, then **Sync** in the dialog. Once the sync finishes, the row is gone. Had it remained, she would have contacted Anthropic support.

**Remote machine.** Before touching processes, Dana makes sure Desktop is quit on both computers Sam connected from, since Desktop can reconnect unprompted and would install Claude Code and its helper again. Logged in as Sam on the remote machine, she runs:

```bash
pgrep -fl "$HOME/.claude/remote/"
```

Two entries show a version like `2.1.321-3fb3e65`, which marks Claude Code on Linux. On macOS the marker would be a path under `ccd-cli/`. Another entry is `server`, Desktop's helper. She runs `kill` on the two Claude Code PIDs and repeats `pgrep` until neither appears. Only then does she `kill` the `server` PID, because stopping the helper first can leave one of Claude Code's commands running. Background programs and the installed files come next.